**We're rolling out Cowork and I figured daily active users only counts people who chat with Claude. Will Cowork-only staff show as inactive in the Claude Enterprise Analytics API?**

They count as active, provided the session had real activity. The Claude Enterprise Analytics API marks a user active for a day when any single one of these is true:

* They had at least one Cowork session with tool use or message activity.
* They sent at least one chat message in Claude.
* They had at least one Claude Code session, local or remote, that is associated with your Claude Enterprise organization and included tool use or git activity.

Meeting one condition is enough, so a person who works only in Cowork, or only in Claude Code, needs no chat message to be counted that day.